**Can a Managed Agents domain filter target one section of a site?**

*Q: We'd love our agent to look only at a company's blog and skip the rest of their site. Could I list `example.com/blog` in the allow-list for both web tools?*

Only for one of them. In Claude Managed Agents, a `web_fetch` domain entry cannot include a path at all. A `web_search` entry can have a path suffix, provided it contains no spaces, no `?`, no `#` and none of `$ , | ^ !`.

```json
{ "type": "web_search", "name": "web_search", "enabled": true, "allowed_domains": ["example.com/blog"] }
```

Be aware that the search provider treats the suffix as a URL pattern when matching, so plain hostnames are the preferred choice. For `web_fetch`, list `example.com` with no path.